**Did the script survive when its call was closed?**

The answer depends on why the Claude Managed Agents server closed the call. In a session with async tools, a script (started by the agent to make tool calls) keeps going if its waiting call closed because you took the tool off the primary thread's agent. It is gone if the call closed because the server ended the script. One cause of that is the agent ending it. Another, which ends every script on each thread it reaches, is `user.interrupt`.